**One hard-coded string can't confirm every kind of delete**

Imagine a helper function that wraps all four Claude Compliance API delete endpoints for a Claude Enterprise organization and compares each response against `claude_chat_deleted`. The comparison is right for Delete chat alone. For files, project documents, and projects, the helper needs the value given in each endpoint's response schema. The field being compared is `type`, the discriminator that arrives with `id` in the small confirmation envelope, and checking it is the step to take before marking a delete as confirmed.

```json
{"id": "claude_chat_01H5CWunD7RpVJ5bHa8RCkja", "type": "claude_chat_deleted"}
```